**Q: Is there a way to tell the agent when to take notes, or is memory use entirely up to it?**

You can direct it in the task prompt. The Claude Cookbook's combined demo (March 20, 2026) ran the Claude API's memory tool, which stores notes in `/memories`, alongside tool-result clearing and compaction. Its prompt told the research agent to work in two batches, record a note after each batch before moving on, and save a comparative summary for later sessions. Two lines from that prompt:

```text
Work in two batches, recording a note after each batch before moving on.
Save a comparative summary to /memories so future sessions can build on it.
```

In that run the agent created `batch1_notes.md`, `batch2_notes.md` and `comparative_summary.md` in `/memories`. The request used the betas `context-management-2025-06-27` and `compact-2026-01-12`.